**The `agent_with_overrides` object and its five override fields**

`agent_with_overrides` is a `type` accepted by the `agent` field of CreateSession in Claude Managed Agents (beta header `managed-agents-2026-04-01`). The object names an agent by `id`, may add a `version`, and can replace `model`, `system`, `tools`, `mcp_servers` or `skills`. Each replacement is session-local, meaning it applies to the session being created. The request below leaves `version` out, which this form allows.

```json
{
  "agent": {
    "type": "agent_with_overrides",
    "id": "agent_abc123",
    "system": "Answer in Spanish."
  },
  "environment_id": "env_abc123"
}
```